Theme review and theme refinement are steps 4 and 5 of thematic analysis in the synthesize-research skill from Anthropic's product-management plugin. Review checks the themes against the data: whether each has sufficient evidence, whether they are distinct from each other, and whether they tell a coherent story. Refinement defines and names each theme clearly, with a 1-2 sentence description of what it captures. The report step then writes the themes up as findings with supporting evidence.